For a conference-planning tool, the organizer's agent has two kinds of side jobs. Checking venue details suits an inexpensive helper the developer already defined. Working out a full three-day schedule suits a duplicate of the main agent. The developer wants both choices spelled out in the configuration.

Claude Managed Agents (beta) takes this in the `subagents` key of the lead's `multiagent` block. Subagents run as threads, each a separate conversation inside the same session. Put the helper's ID and `{"type": "self"}` in `predefined_agents`, and turn inline agents off. In the Python SDK, with `worker` returned by an earlier `client.beta.agents.create(...)` call:

```python
multiagent={"type": "multiagent_20261001",
            "subagents": {"type": "enabled", "predefined_agents": [worker.id, {"type": "self"}],
                          "inline_agents": {"type": "disabled"}}}
```

The worker runs on its own `model`, `system` and `tools`. A copy has the lead's model, system prompt and tools but cannot delegate further.